**Ending repeated uploads and repeated explanations**

Attaching the same documents to Claude again and again, or restating the same rules about format and brand voice, is a sign that the material needs a lasting home. Claude offers a space devoted to a single continuing piece of work, where those files and a short set of instructions are added once and known from the start of each conversation held there. That space is called a Project.